**If I tell the employment-legal investigation skill that no attorney has seen our response to a complaint, am I just stuck?**

You won't get the external-response draft, but you get a brief to bring to an attorney. For a non-lawyer in that position, the internal-investigation skill in Anthropic's claude-for-legal employment-legal plugin lays out a brief covering:

- the allegation, the forum and the deadline;
- what the investigation surfaced: findings by allegation, documents reviewed, witnesses interviewed, and whether Upjohn warnings were given;
- unresolved evidentiary threads or credibility contests;
- what the proposed response says and what it implicitly concedes;
- open questions and anything unresolved;
- what could go wrong, such as privilege waiver, inconsistent factual statements or a missed affirmative defense.

The brief also suggests questions to put to the attorney.